**How to spot-check Claude Fable and Claude Haiku limits from a shell**

A few curl requests to the Models API of the Claude Platform return live limits for the models that a project depends on. No SDK is required.

1. **Pick the models.** The current, recommended set spans five families, all Active: Opus (5.6, 5.5, 5, 4.8, 4.7, 4.6), Sonnet (5.6, 5.5, 5, 4.6), Fable (5.2, 5.1, 5), Mythos (5.2, 5.1, 5) and Haiku (5.5, 4.5). Mythos models are available to verified organizations only. This walkthrough covers Fable and Haiku.

2. **Write down the aliases**, the identifiers used in requests. Claude Fable 5.2 is `claude-fable-5-2`, Claude Fable 5.1 is `claude-fable-5-1` and Claude Fable 5 is `claude-fable-5`. Claude Haiku 5.5 is `claude-haiku-5-5` and Claude Haiku 4.5 is `claude-haiku-4-5`.

3. **Request each model**, with the API key in `ANTHROPIC_API_KEY`:

```bash
for id in claude-fable-5-2 claude-fable-5-1 claude-fable-5 \
          claude-haiku-5-5 claude-haiku-4-5; do
  curl https://api.anthropic.com/v1/models/$id \
    -H "x-api-key: $ANTHROPIC_API_KEY" \
    -H "anthropic-version: 2026-10-21"
  echo
done
```

4. **Read two fields** in each JSON response. `max_input_tokens` is the context window, and `max_tokens` is the maximum output.

5. **Compare with the published limits.** The three Fable models are each listed at a 1M context window and 128K max output. Claude Haiku 5.5 is listed at those same figures, whereas Claude Haiku 4.5 is listed at 200K context and 64K output. A move from Claude Haiku 4.5 to Claude Haiku 5.5 therefore gives five times the context and twice the output.

When a question concerns live capability data, rely on the Models API response instead of a cached table.